"Present, none for this plant" is a status on the Record types line of the sample `### ERP scope` section in the Claude for Manufacturing plugin. It marks an ERP record type that exists in the account but holds nothing belonging to the plant. The line gives every record type a status, and this one appears alongside "present" and "absent":

```markdown
- **Record types:** item, assemblyitem, salesorder, purchaseorder, itemreceipt,
  inventorynumber, vendor, location - present. itemfulfillment - present, none
  for this plant. workorder - absent
```